An internal tools engineer plans to run the same research assistant in a browser now and in a team messaging app later. He asks whether he must write bold text and lists differently for each place.

He can write them once. In the Chat SDK × Claude Managed Agents quickstart (anthropics/claude-quickstarts), replies are sent with `thread.post()`, a method from Vercel's Chat SDK that takes standard markdown. The surface determines what happens next. On Slack or WhatsApp, the Chat SDK converts the markdown to that platform's own markup. On web, the markdown passes through unchanged, and the page code in `web/app.tsx` renders it with `react-markdown`.

The engineer keeps posting standard markdown through `thread.post()`, and a browser page of his own would need to render it, as `web/app.tsx` does.